# Symptom guide: a new Plugins API integration is rejected on its first calls

**Every path returns `404`.** If the URLs are spelled correctly, the Plugins API may not be enabled for the organization, in which case the endpoints appear not to exist. When only one path fails, the resource itself was not found.

**`400` with `this endpoint is not supported for this organization type`.** The organization is not a Claude Enterprise organization.

**`400` on a request that looks fine.** Look for a query parameter the endpoint does not know, invalid input, or an operation that does not apply to this plugin or marketplace. Then inspect the headers. Without the `ce-plugins-2026-09-01` beta, a request is refused when `anthropic-version` is missing or invalid, and when it names an unrecognized beta, a beta the organization cannot access, or two betas that conflict.

**`401`.** No `x-api-key` header arrived, or the key is unknown.

**`403`.** Either the key is short of a scope, or the target is a member's plugin or personal marketplace and the request tries to upload to it, switch its served version, or set its default. Deleting a member's plugin is not blocked.

**`409`.** A name is in use, a version's `content_scan` reads `processing`, or a conflicting upload is underway. Where causes need different handling, `error.details` adds `error_code`, and `plugin_id` or `plugin_version_id` when one is involved:

```json
{
  "type": "error",
  "error": {
    "type": "invalid_request_error",
    "message": "...",
    "details": {
      "error_code": "plugin_name_taken",
      "plugin_id": "plugin_01Hq3vX8kZcN2mB7pR4tY9wL"
    }
  },
  "request_id": "req_018EeWyXxfu5pfWkrYcMdjWG"
}
```

**`413`.** The body is above 200 MB (upload) or 32 MB (marketplace validation).

**Still stuck.** Errors follow the standard Claude API shape, so give support the `request_id` from the body.